**Q: I allowlisted a Claude in Chrome tool in `permissions.allow`, but Code sessions in Claude Desktop on 3P still review its calls. Did I write the rule wrong?**

The rule may be fine, because this is how it works. In a Code session, an allow rule for a Claude in Chrome tool doesn't end the review. The Auto mode safety classifier keeps checking calls such as a navigation, typing, or running a script, and where the classifier can't run, Claude Code asks the user. Bypass permissions mode is the exception, and it depends on version. Claude Desktop 20.24353.0 or later runs Claude in Chrome calls without a review when the session is in bypass permissions mode. Earlier versions do that only after Claude Code's built-in safety check ends.